Getting a bearer token for a Claude API request takes a single command once the `ant` CLI is logged in with `ant auth login`. The value needed is the access token of whichever profile is currently active in the CLI. It is printed by this command, whose output can then go into a request's `Authorization` header:

```bash
ant auth print-credentials --access-token
```